**Spot the bug in my reply to a code-issued tool call**

*Claude's script in the code execution container is waiting on `toolu_01`. I send a user message with the result, then `{"type": "text", "text": "What should I do next?"}`. What's wrong?*

The trailing text block makes the message invalid. This is programmatic tool calling on the Claude API, and a reply to a pending programmatic call may hold only `tool_result` blocks. Remove the text and send this:

```json
{
  "role": "user",
  "content": [
    {
      "type": "tool_result",
      "tool_use_id": "toolu_01",
      "content": "[{\"customer_id\": \"C1\", \"revenue\": 45000}]"
    }
  ]
}
```

Text after results is accepted only when you answer regular client-side tool calls.